# Act, wait, ask or stop: sorting the later steps of EFS through a vendor

Once Anthropic has decided on an application that a company made from its software vendor's link, each remaining step toward Enterprise Frontier Safeguards (EFS, in beta) calls for one of four responses. The status labels below come from the Verification Portal (https://portal.anthropic.com), Anthropic's site for applying to programs.

**Act, but read first.** Turning EFS on starts with reading what getting access changes. The admin then opens **Enterprise Frontier Safeguards** under **Programs** and clicks the setup button shown, such as **Finish setup**. Some setup choices, among them accepting the terms and linking another of the company's organizations, can't be undone by the company itself.

**Wait.** When **Not eligible yet** appears together with a statement of when the company can apply again, the company holds off until then and clicks **Apply again**. A company that was approved earlier can see this status too, since it also appears after an approval ends.

**Ask Anthropic.** Three displays point to **Contact support** for EFS:

- **You're approved** with **Set up organizations**, where the EFS terms aren't open to the company
- **Setup isn't open for this organization yet**, where the approved company's organization can't accept the terms
- **Not eligible yet** with nothing about when to reapply

**Ask the vendor.** How to set up the bucket and key is a question for the vendor, which connects them and turns EFS on in its product.

**Stop.** An admin who is about to add cloud resources in the Claude Console for requests sent through the vendor's product should leave them out and go to the vendor for the bucket and key setup.